An operations manager at a logistics company spends most of her day talking to Claude, and the company's automations live in Duvo. She wants to know whether she can look after those automations from Claude.

The Claude marketplace lists a plugin for this, named Duvo. Its one-line description reads "Create, monitor, and manage your Duvo automations", which covers all three parts of her job: building new automations, watching the ones that run, and keeping them in order.

To get it, she opens the listing at claude.com/marketplace/plugins/duvo-mcp and selects "Add to Claude", a link that opens in a new tab. The plugin works by connecting her own Duvo workspace.